Moving pipelines from Apache Airflow 2.x to 3.x is a task with dedicated upgrade help in the Claude plugin marketplace. A user can ask for it with a prompt like "Help me migrate this DAG from Airflow 2 to 3", where a DAG is an Airflow pipeline definition. The plugin providing this migration assistance is Data Engineering.